**What different compliance activities have in common**

A sign-out, an integration disconnection and a magic link sign-in are different events, yet the Compliance API (GET `/v1/compliance/activities`) gives their objects (`UserLoggedOut`, `IntegrationUserDisconnected`, `MagicLinkLoginSucceeded`) the same base fields. The acting party is always present, in the required `actor`, which may be a `UserActor`, an `APIActor`, an `UnauthenticatedUserActor` or another actor kind. The kind of event is in `type`. Code should tolerate a missing `id` or `created_at`, and should accept `organization_id` and `organization_uuid` being either absent or null.